**Which domains should my proxy rule match for Claude Tenant Restrictions, and can I leave TLS inspection off?**

Match four domains: claude.ai, api.anthropic.com, claude.com and anthropic.com. TLS inspection cannot be left off, because it is required for this rule. Tenant Restrictions, available to Enterprise plans and Console organizations, depend on your proxy injecting a header that lists the organizations allowed to use Claude from your network. The rule looks like this:

```
Rule: Claude Tenant Restriction
Application: claude.ai, api.anthropic.com, claude.com, anthropic.com
Action: Inject Header
Header Name: anthropic-allowed-org-ids
Header Value: <your-org-uuid>
TLS Inspection: Required
```

For the header value, enter your organization UUID, or several UUIDs separated by commas with no spaces.